A nonprofit may want to adopt AI across the whole organization without drifting from its mission and values. Claude Academy has material on exactly that, together with coverage of research, writing and data analysis for nonprofit work. All four topics are taught in "AI Fluency for nonprofits", one of the starting points in the Claude for nonprofits collection.